`structured_output` is a field on the result message in the Claude Agent SDK. When an agent that was given an output schema finishes, this field holds the validated data matching that schema. It has the same name in TypeScript and Python. For a prompt asking the agent to research Anthropic with a company schema, printing it in TypeScript looks like this:

```typescript
console.log(message.structured_output);
// { company_name: "Anthropic", founded_year: 2021, headquarters: "San Francisco, CA" }
```

If validation doesn't succeed within the retry limit, the result is an error instead of structured data.